The bucket's lifecycle rules are the sole route to permanently deleting an object version under `slab/` in a customer-owned Amazon S3 bucket for Enterprise Frontier Safeguards (EFS, in beta). The guarantee holds only while versioning is on and the bucket policy still contains `NobodyHardDeletesSlabVersions`, the statement that denies `s3:DeleteObjectVersion` under `slab/` to everyone. Anthropic's roles have no power to change versioning, the bucket policy, or the lifecycle rules.